A quality manager at a small machine shop is describing what the plant can make. She mentions that the team could probably hold a tighter tolerance than it ever has, given a good week, and wonders whether to put that number down.

In Anthropic's Claude for Manufacturing plugin, this question comes up in Step 7 of the `onboarding` skill, which sets the plugin up for one plant. Step 7 captures the capability profile: materials, processes, size envelope, demonstrated tolerance capability and certifications held. The skill tells Claude to ask for demonstrated capability, not aspirational capability, because "this is the basis on which work gets declined." The tolerance that belongs in her profile is therefore the one the shop has actually shown it can hold. The figure it hopes to reach is not what Claude is told to ask for.